A product manager at an agricultural supplier wants an assistant that understands seed grades and regional planting terms. His first thought is to budget for training a custom model on the company's catalogues.

Prompt engineering with Claude, meaning shaping the instructions and material sent to the model, may cover the need. A reference answer in the Claude Cookbook's retrieval augmented generation (RAG) guide, published July 2, 2024, stated a key advantage over fine-tuning: a model can be adapted to a domain by supplying domain-specific context in the prompt, with no retraining.

For him, that means placing the glossary and relevant catalogue passages in the prompt next to the question. The guide's judge, Claude 3.5 Sonnet, treated this point as central. It marked an answer incorrect for discussing only resource efficiency, cost and speed while missing domain adaptation through context.